**Letting upstream API errors propagate out of an MCP tool**

A tool handler does not have to catch the errors raised by its upstream API call; the mcp-builder skill's Node/TypeScript v2 guide says it can let them propagate. What the MCP client then receives is an `isError: true` result, and its text is whatever the thrown error held in `message`, for example "Rate limit exceeded. Wait a minute before making more requests." This applies to anything thrown from a tool handler, and the component that performs the conversion is v2 of the MCP TypeScript SDK.